**Sonnet 5 pricing in `/model` and the `claude-api` skill**

The `/model` picker and the bundled `claude-api` skill in Claude Code were both updated in version 2.1.243, dated August 25, 2026. They began presenting Sonnet 5's pricing of $2/$10 per Mtok (million tokens) as the model's standard list price. Before the update, that pricing had been shown as a limited-time promo.